A school-timetabling vendor's build machine runs OpenSSL 1.1.1, and the developer's signing script relies on `-copy_extensions`, which exists only in OpenSSL 3.0 and later. She needs a server certificate so Claude can reach her in-cluster MCP server.

For a manual deployment (`setup.enabled: false`) of the Anthropic Helm chart for MCP tunnels (research preview on Claude Platform), `-extfile` does the job and works on OpenSSL 1.1.x. With her CA in `data/ca.crt` and `data/ca.key`, and `TUNNEL_DOMAIN` exported from the domain shown in the Console, she runs:

```bash
cat > data/tls.ext <<EOF
subjectAltName = DNS:${TUNNEL_DOMAIN},DNS:*.${TUNNEL_DOMAIN}
authorityKeyIdentifier = keyid,issuer
extendedKeyUsage = serverAuth
EOF

openssl req -newkey rsa:2048 -nodes \
  -keyout data/tls.key -out /tmp/server.csr \
  -subj "/CN=${TUNNEL_DOMAIN}"
openssl x509 -req -in /tmp/server.csr \
  -CA data/ca.crt -CAkey data/ca.key -CAcreateserial \
  -out data/tls.crt -days 90 \
  -extfile data/tls.ext
```

The CA-signed certificate in `data/tls.crt` is valid for 90 days and carries the required `*.<tunnel-domain>` SAN.